**`managedMcpServers` entry for Salesforce**

`managedMcpServers` is the key in Claude Desktop's managed configuration or bootstrap response that holds the Salesforce MCP server entry when an organization uses MDM or a bootstrap server. `YOUR_CONSUMER_KEY` stands for the Consumer Key of the agent registered for Claude Desktop in Salesforce's Headless Toolkit App.

```json
{
  "name": "salesforce",
  "transport": "http",
  "url": "https://api.salesforce.com/platform/mcp/v1/platform/headless",
  "oauth": {
    "clientId": "YOUR_CONSUMER_KEY",
    "authorizationServer": ["https://login.salesforce.com"],
    "callbackHost": "localhost"
  }
}
```